# Annotated Python: two pure functions for Claude `wait` calls

In async tools on the Claude Messages API, Claude calls the wait tool as it calls any application-run tool. The response has `stop_reason: "tool_use"` and a block like `{ "type": "tool_use", "id": "toolu_02", "name": "wait", "input": { "timeout_seconds": 120 } }`. The application decides how long to leave that call unanswered (the hold) and how to word its answer.

```python
DEFAULT_LIMIT = 300  # this application's own choice

def hold_limit(wait_input, max_wait_seconds, any_running, other_calls):
    if not any_running or other_calls:
        return 0
    limits = [v for v in (wait_input.get("timeout_seconds"), max_wait_seconds)
              if v is not None]
    return min(limits) if limits else DEFAULT_LIMIT

def wait_content(has_late_result, still_running, held_seconds):
    if has_late_result:
        return "A result arrived."
    if still_running:
        return f"No news. The wait ended after {int(held_seconds)} seconds."
    return "No call is running."
```

**`not any_running`.** With no call in progress, no result can come, so the hold is skipped.

**`other_calls`.** One `user` message answers every call in a response, so holding would delay the other tool's first result. Set this flag for a server tool call or an MCP connector call with no result as well.

**`min(limits)`.** Claude may set `timeout_seconds` to limit this one wait, and the declaration may set `max_wait_seconds`. The smaller applies. The API acts on neither, and when both are absent no limit exists, which is why this code supplies a default. The limit is an upper bound: a ready result or a user message ends the hold sooner.

**`wait_content`.** The three strings are Anthropic's recommended wording, which tells Claude how the wait ended and which the API doesn't check. `has_late_result` is true for a running or a final late result. The seconds are whole, and `0` when the call wasn't held.